One lever at a time, three runs each, and a 10% floor below which a cost difference counts as nothing: those rules govern the Claude Platform figures on managing an agent's context. The reference setting already had prompt caching, image resizing and tool search switched on, so the reported effects of context editing, compaction and the prune come on top of those savings. Anthropic ran the comparison on two workloads, an agent triaging 20 issues and a long version of that job, with Claude Sonnet 5 at its default thinking behavior. This is the input trimming and context lifecycle measurement of August 19, 2026.